An `ant auth login` profile and Workload Identity Federation are the two standard ways to give the Anthropic Terraform provider a credential for the Claude API. The login profile is meant for someone who runs Terraform personally at a terminal. Federation is meant for pipelines and any other automation. Whichever applies, first find out what scope the resources in your configuration require, and only then set the credential up.